**Q: Why would the catalyst-calendar skill care who attends a conference? And do I really have to re-enter monthly data releases by hand each time?**

On the first point, the catalyst-calendar skill in anthropics/financial-services calls conference attendance lists valuable and frames the reason as a question: "which companies are presenting and which are conspicuously absent?" An analyst is meant to look at both the presenters and the missing names. On the second point, the skill notes that some catalysts are recurring, with monthly industry data as its example. Its guidance for those is to build a template and auto-populate it, so the repeating entries do not need to be rebuilt each time.